A general counsel splitting review work between a paralegal and an attorney sees bracketed notes scattered through a timeline and needs to know what each kind asks for.

The working chronology template in the chronology skill of Anthropic's claude-for-legal litigation-legal plugin defines four markers:

```
[VERIFY: factual assertion — date, attendees, content]
[UNCERTAIN: legal characterization — e.g., whether an event establishes a regulatory trigger]
[CITE NEEDED: Bates / exhibit / depo page:line]
[SME VERIFY: privilege status | borderline significance call]
```

`VERIFY` marks a factual assertion, such as a date, attendees or content, that is not yet confirmed against the underlying document. `UNCERTAIN` marks a legal characterization. `CITE NEEDED` marks a missing Bates, exhibit or deposition page:line citation. `SME VERIFY` marks a point where counsel's judgment is needed, either on privilege status or on a borderline significance call. Each label names a different follow-up, which helps him sort the review.